Teams that repeat design QA on a regular basis want their design system source, such as the tokens file and component inventory, to remain attached from one drift review to the next. In Claude Cowork, the way to get that is to take the working folder already shared with Claude in the Claude desktop app and create a project from it.